**Frontmatter hooks can miss a skill's injected commands in Claude Code**

The first time a skill loads in a Claude Code session, and whenever it loads inside a subagent, the shell commands it injects execute without the hooks declared in that skill's frontmatter. For a forked skill, neither its frontmatter hooks nor those in its subagent's definition apply to its injected commands. A plugin or a settings file, managed settings for example, is therefore the place for a blocking `PreSkillShellCommand` hook, an event that needs v2.1.332 or later.